Only three jobs were visibly busy in a school-lunch planning tool when the agent reported that it couldn't launch another. The session had already finished dozens that semester, so the developer guessed at a lifetime quota.

There is none: a Claude Managed Agents session can start any number of workflow runs over its life. A workflow run (dynamic workflows, beta) is one execution of an agent-written program that runs many agents. The limit is on runs open at once, 10 by default, and idle runs count. Three running plus seven idle fills the session.

At that limit the server refuses the start. The agent's tool call gets an error, and the client receives a `workflow_run.error` whose `error.type` is `max_workflow_runs_error`. To free room, the developer waits for a run to end or sends a `user.message` asking the agent to stop runs it no longer needs.